Two layout mistakes keep a committed skill hidden from a cloud session in Claude Managed Agents (beta). One is dropping the file straight into the skills folder as `.claude/skills/SKILL.md`, with no directory of its own. The other is adding an intermediate folder, as in `.claude/skills/tools/code-review/SKILL.md`. Moving that second file to `.claude/skills/code-review/SKILL.md` fixes it for new sessions, because the discoverable pattern at the repository root is `.claude/skills/<skill-name>/SKILL.md`.